# Role comparison: interest group Facilitator and working group Lead in MCP

The Model Context Protocol (MCP) project calls the head of a working group a Lead and the head of an interest group a Facilitator. The roles share a base of duties, and the working group Lead has additional ones.

**Shared work.** Both organize and chair regular meetings, build agendas with participants and publish them in advance, and ensure that notes appear afterward. Both keep the charter and other documentation current, along with the member and access lists in the access repository. Both are responsible for attracting and keeping members from many organizations and viewpoints.

**The Facilitator's setting.** An interest group, such as Security, exists to identify a problem and discuss it, and it continues while the topic remains relevant. The Facilitator guides it toward problem statements, use cases, recommendations, and input for working groups and for Specification Enhancement Proposals (SEPs).

**What a working group Lead adds.** The Lead carries the group's proposals through the SEP process until they are resolved. The Lead also triages in-scope SEPs and closes those that do not match the roadmap, explaining why in writing on the pull request; an author can appeal that closure to Core Maintainers. When a decision is blocked, the Lead escalates it to Core Maintainers with clear context. The group's roadmap, which is the Active Work Items part of its charter, is the Lead's to keep current and to feed into the project roadmap. Finally, the Lead regularly checks the group's general direction with one or more Core Maintainers and posts an update each quarter.